**Why `tools/list` waits during a load test**

If a `tools/list` sent through mcpdo, the MCP Inspector's daemon-backed client, does not start while a load test is under way, it is queued behind that test. Each connection processes calls one by one, and the entire load run is treated as one of them. Commands on different connections proceed normally, and `resources/subscribe` or `logging/tail` streams started earlier keep going. The queued command starts when `mcpdo tools/call --load` finishes.